A quiz-answering study app added a stronger model as backup for its cheaper Claude model. Costs rose, accuracy stayed flat, and nobody knows why.

The number to check is the consult rate: how often the executor (the model running the task) calls the advisor tool, a beta feature, to ask the stronger model. An advisor helps only when consulted, so the team should measure this rate on its own questions.

Anthropic saw the same symptom. On GPQA Diamond, Claude Haiku 5.5 and Claude Sonnet 5.5 at default effort never consulted their Claude Opus 5.5 advisor on 198 questions, with no system prompt asking them to. Scores stayed within noise while cost per question rose 12% and 25%. On Chartography, Claude Opus 5.5 at `low` consulted a Claude Fable 5.1 advisor on 1 of 300 tasks and scored 61.7, 7 points below the executor alone.